**Q: Which tickers, and how many, work best when demoing the Research Desk workshop live?**

The presenter notes in Anthropic's Research Desk workshop (`research-desk` in `anthropics/cwc-workshops`) assume NVDA and AMD were seeded beforehand. For Act 3, they suggest analyzing a ticker you didn't seed, such as MU or AVGO. While it runs, walk through the seeded session in the Claude Console (sub-agent threads, grader events) and the seeded scorecard row and memory note in the app.

For Act 5, the notes call three tickers "the sweet spot", about 10 minutes of fan-out to analyst sessions. Since the desk memory already holds the seeded notes, the audience also sees the head-of-research agent read memory first and dispatch only for what it doesn't know.